**Q: My client launches MCP servers over stdio, some old and some new. How do I tell which kind I've got?**

Send `server/discover` first. The Model Context Protocol (MCP) specification version 2026-07-28 says that a client on the stdio transport **SHOULD** do this when it supports both kinds of server: modern ones, which use per-request `_meta`, and legacy ones, which use the `initialize` handshake. The reason is that stdio has no per-request HTTP status code to drive a fallback. The `server/discover` request, which normally asks for a server's versions, capabilities and identity, serves here as a backward-compatibility probe. The exact fallback rules are defined in the stdio transport's Backward Compatibility part of the specification.